A developer at a film distribution company is asked to pull the sessions belonging to two particular team projects, both created in the new projects experience of Claude Enterprise. Her first plan is to fetch every remote session and sort them out in her own code.

The Compliance API offers a shorter route. On November 30, 2026, it began covering the new projects experience, in beta for Claude Enterprise organizations. The project endpoints return these projects with `is_coordinated` set to `true` and with IDs that start with `chan_`. The remote session endpoints return their sessions.

She finds the two `chan_` IDs through the project endpoints, then passes them in the `project_ids[]` filter on the remote session list, which returns the sessions of the named projects. That filter takes only the IDs of new-experience projects, so it cannot be used with a classic project's ID.